# How to assemble a Claude Managed Agents transcript from OpenTelemetry spans

A Claude Managed Agents session doesn't map to a single trace. Its spans can be in more than one trace, so a transcript is built by grouping spans on two session attributes.

1. **Collect by session.** Select the spans whose `anthropic.session.id` string equals the session ID. Methods that don't act on one session, such as `anthropic.sessions.list`, produce spans without this attribute, so they fall outside the result.

2. **Split by thread.** The string in `gen_ai.conversation.id` is the ID of the session thread that the span belongs to. Expect gaps: Anthropic SDK spans with no thread omit it unless you set the SDK's conversation ID option, and API spans for Sessions API requests omit it unless the request goes to one thread.

3. **Check for an override.** If the application sets the SDK's `conversation_id` option (`conversationId` in TypeScript, Java and PHP, `ConversationId` in C#, `option.WithOpenTelemetryConversationID()` in Go), your own conversation ID replaces the thread ID in that attribute.

4. **Render the tool activity.** Each tool use or tool result event becomes one message part in the format of the OpenTelemetry GenAI conventions. Calls appear as `tool_call` and come from `agent.tool_use`, `agent.custom_tool_use` and `agent.mcp_tool_use`, the last with `anthropic_mcp_server_name`. Results appear as `tool_call_response` and come from `user.tool_result`, `user.custom_tool_result`, `agent.tool_result` and `agent.mcp_tool_result`.

5. **Leave out a reasoning column.** For Messages API requests, a `thinking` block is recorded as a `reasoning` part, minus its signature. Managed Agents spans have no such part, because the `agent.thinking` event doesn't include the thinking content.